**Q: I'm new to this. What do I switch on in Claude Desktop so Claude Code cloud sessions can use my computer?**

Open **Settings > Code** or **Settings > Claude Code** in Claude Desktop and scroll to the **Remote Control** group. Three things need attention there:

1. Set the **Use Remote Control from your phone and other devices** dropdown to **Continue and start new sessions** or **Only start new sessions**.
2. Under **Cloud sessions on this computer**, turn on **Let cloud sessions use this computer**, then select **Allow**.
3. Check the **Folders** list. If the folder Claude should work in is missing, select **Add folder**.

On Windows, when Claude can't use the computer, a line under **Folders** gives the reason. The feature is available on Pro, Max, Ultra, and Team plans.